# Design note: how often listeners write in three email agent UI examples

A listener, in the email agent demo of `anthropics/claude-agent-sdk-demos`, is a TypeScript script that reacts to email and can update persistent UI state. Three examples from the demo's UI State and Components Specification, a design spec rather than a record of shipped behavior, differ in which emails their listener cares about.

**Every email event.** The Email Analytics Dashboard has the widest scope, because `analytics-tracker-listener.ts` updates `email_analytics` on every event. The state consists of maps and counters:

```typescript
initialState: {
  volumeByDay: {},
  volumeByHour: {},
  volumeBySender: {},
  responseTimeByContact: {},
  avgResponseTime: 0,
  unreadCount: 0,
  totalEmails: 0
}
```

Its actions are `filter-analytics.ts`, which filters by date range, and `export-analytics.ts`, which exports a report.

**Every email sent or received.** The Contact Relationship Tracker follows mail in both directions through `contact-tracker-listener.ts`. Its state, `contact_tracker`, starts as `{ contacts: {} }` and is drawn by `contact-timeline.tsx` (interaction history), `contact-heatmap.tsx` (frequency) and `contact-network.tsx` (a graph of relationships). The actions `add-contact-note.ts`, `set-followup-reminder.ts` and `update-contact-importance.ts` add a note, set a reminder and change an importance level.

**One category of email.** The Subscription Manager is the most selective of the three, as `billing-email-listener.ts` looks for billing emails. The `subscription_manager` state holds a list and two totals:

```typescript
initialState: {
  subscriptions: [],
  totalMonthly: 0,
  totalYearly: 0
}
```

Manual changes go through `add-subscription.ts` and `update-subscription-cost.ts`. The job described for the third action, `unsubscribe.ts`, is to mark a subscription as cancelled.